A land-surveying firm keeps a budget spreadsheet whose rows carry only strings like `plugin_01Hq3vX8kZcN2mB7pR4tY9wL`. To put a readable name beside each one, a developer has been paging through the whole plugin inventory and searching the results.

With the ID already known, the Plugins API for Claude Enterprise organizations can return that single plugin directly through `GET /v1/organizations/plugins/{plugin_id}`. The Python SDK method is `retrieve`:

```python
client = anthropic.Anthropic()

plugin = client.organization.plugins.retrieve("plugin_01Hq3vX8kZcN2mB7pR4tY9wL")

print(f"id: {plugin.id}")
print(f"name: {plugin.name}")
```

The returned object exposes the plugin's fields as attributes, so `plugin.name` fills the spreadsheet column. The call needs an Enterprise Admin API key with the `read:plugins` scope. It is not available to Claude Platform (Claude Console) organizations or to organizations with HIPAA readiness enabled.